**Sending the full history on each tool runner request**

The beta tool runner of the Anthropic TypeScript SDK has two ways to carry a conversation. Unless told otherwise, it holds the conversation in a message thread. The alternative is to include the entire history in every request it makes. To choose the second behavior, create the runner through `toolRunner()` with the option `thread: false`. Here `readFileTool` stands for an existing tool.

```ts
const runner = anthropic.beta.messages.toolRunner({
  model: 'claude-sonnet-5-6',
  max_tokens: 1000,
  thread: false,
  messages: [{ role: 'user', content: 'How many orders shipped late last week?' }],
  tools: [readFileTool],
});
```